**Q: If I define clear categories for email triage, does Claude Cowork need anything else from me to judge what's important?**

It does better with more. Anthropic's Claude Cowork product guide advises giving Claude Cowork a quick rundown of the people and projects that matter before it starts triaging. The guide's sample line is "anything from the board or referencing a sales pipeline dashboard should escalate to me first," and it says such a line helps sort signal from noise far more accurately than category rules alone. Without that context, the guide explains, Claude has to guess at importance from sender domains and subject lines. That approach works for obvious cases but misses the nuance.